**Starting a new Java MCP server project with Spring**

To bootstrap a fresh project for a Java Model Context Protocol (MCP) weather server, a developer opens https://start.spring.io/, the site of the Spring Initializer. Version floors apply to both the runtime and the framework. An installation older than Java 17 falls short, as does any Spring Boot release before 4.1.x. These minimums, Java 17 and Spring Boot 4.1.x, are the system requirements of the Spring AI-based MCP server quickstart.